Suppose a company has deployed a server that exposes its tools remotely over the MCP protocol, and a developer wants Claude to use those tools from an application built on the Claude API. The developer needs the feature that links Claude to third-party remote MCP servers. That feature is Anthropic's MCP connector, also referred to as the MCP connector API.